**Why would I need to keep each customer's connection ID if Claude Platform OAuth lets me revoke by user profile?**

You need those IDs to recover from a failed revocation. In Claude Platform OAuth, which is in beta, a revocation sent with `user_profile_id` (a `uprof_` ID) targets all of your app's connections on that profile. If it fails with `503`, you have a day to retry it and finish the job. A retry after that day still ends active connections, but it no longer revokes what remains of the connections that the failed request ended, such as their OAuth tokens. To revoke those remains, send each stored `connection_id` (an `ocon_` ID, returned by the code exchange) to `https://auth.claude.com/v1/oauth/revoke`. A `connection_id` request can be retried at any time.